**What Claude can call through the Claude Code JetBrains plugin**

The JetBrains plugin gives Claude no tool for executing code. Its local MCP server, `ide`, does host several tools, yet most are internal RPC calls that serve the Claude Code CLI's interface, for instance reading selections and opening diffs. Those are removed from the tool list before Claude receives it. One read-only tool remains visible to the model, and hooks see it under the name `mcp__ide__getDiagnostics`.